**`drawParticipant` in the Zoom Layers API**

`drawParticipant` positions a participant's video feed on the canvas of the Zoom Layers API. It takes a `DrawParticipantOptions` object and returns a promise of `GeneralMessageResponse`. The participant is identified by `participantUUID`, a string that is specific to the meeting. An older parameter, `participantId`, is marked deprecated in the Zoom plugin's reference in anthropics/knowledge-work-plugins, which directs developers to `participantUUID`.

```typescript
drawParticipant(options: DrawParticipantOptions): Promise<GeneralMessageResponse>
```